**Q: What is the complete list of run errors that can show up as the pause reason for a deployment in the Anthropic Terraform provider?**

A: In the `anthropic_beta_deployment` data source, the failed run's error sits at `paused_reason.error.error`, which has 14 variants:

- `agent_archived_error`
- `environment_archived_error`
- `environment_not_found_error`
- `file_not_found_error`
- `mcp_egress_blocked_error`
- `memory_store_archived_error`
- `organization_disabled_error`
- `self_hosted_resources_unsupported_error`
- `session_resource_not_found_error`
- `skill_not_found_error`
- `unknown_error`
- `vault_archived_error`
- `vault_not_found_error`
- `workspace_archived_error`

Every variant is read-only. The enclosing `paused_reason` attribute, which says why a Claude Managed Agents deployment is paused, is non-null only when the deployment's `status` is `paused`. The provider is in public beta and may have breaking changes.